The `cold-start-interview` skill of the commercial-legal plugin in Anthropic's claude-for-legal repository includes a research connector prompt. It tells Claude to say: "Before your first contract review: connect a research tool. Without one, I'll flag every citation as unverified — with one, I verify them against a current database." The prompt goes on to give two ways of connecting. In Cowork the path is Settings → Connectors, and in Claude Code the user authorizes the tool when a skill prompts for it.